Both parties deal with the same program name when a Claude Platform vendor refers a customer to Anthropic for zero data retention (ZDR). The customer opens **Programs** in the Verification Portal and completes one application, even if ZDR is the only thing it wants. The vendor's company needs Anthropic's approval as well, though setup is not required and the Platform Zero Data Retention terms can be accepted while that approval is outstanding. In both cases the program is Enterprise Frontier Safeguards.